**If I take the cache breakpoint off the old turn and put it on the newest one, haven't I modified the earlier message and broken the Claude API prompt cache?**

No. Moving the `cache_control` marker forward isn't an invalidator, and blocks that carried the marker in earlier requests still produce cache hits. Advancing it each turn is the normal multi-turn pattern:

```
messages[-1].content[-1].cache_control = {"type": "ephemeral"}
```

That line marks the last content block of the most recent turn, so the marker's position differs between adjacent requests by design. When you compare two payloads to hunt for a cache miss, treat that difference as noise: remove the markers before diffing, and look for whatever other change remains in the shared part of the prompt.